`io.modelcontextprotocol/serverInfo` is optional result metadata that carries server identity in the Model Context Protocol (MCP). PR #3002 introduced it in the `_meta` of results after SEP-2575 ("Make MCP Stateless") became Final. The same change removed the top-level `DiscoverResult.serverInfo` field in order to avoid duplicate representations. Servers **SHOULD** include this metadata on every result unless specifically configured not to do so. The current MCP specification is the authority for these requirements.